Hana works in investment banking and needs reported figures and operating metrics for a dozen listed retailers. Until now she has downloaded each company's filings and retyped the numbers into a table. The Daloopa Connector in Claude for Financial Services fits this job. A Connector is an integration that links Claude directly to a financial data provider, and Daloopa provides financial data from 3,500+ public companies. That data includes SEC filings, financial statements and operational KPIs (key performance indicators). Once the Daloopa integration is set up, Hana can ask Claude to bring the retailers' statements and KPIs into her analysis without moving to another platform. The stated coverage is public companies, which matches the listed retailers on her list.